A clinical operations manager is building next year's travel calendar for the staff who check on trial sites. He needs to know when the first and last trips fall and how often to schedule the ones in between.

Section 10.7 (Clinical Monitoring) of the protocol drafted with the clinical-trial-protocol skill, from Anthropic's anthropics/healthcare repository, sets out a schedule. The site initiation visit happens before the first participant is enrolled. The close-out visit happens after the last participant completes the study.

Between them come periodic monitoring visits, whose frequency depends on both risk and enrollment rate:

- High-risk studies are visited monthly or quarterly.
- Moderate-risk studies are visited quarterly or semi-annually.
- Low-risk studies are visited semi-annually or annually.

For a moderate-risk study, the manager would plan a visit each quarter or each half year, taking the enrollment rate into account.